**Can the MCP Inspector load test several tools, resources and prompts at once?**

*Our real traffic is mostly searches, with some resource reads and the odd prompt. Hitting one tool feels unrealistic. Do I run three separate tests?*

One run covers it. `--load-scenario <file>` runs a weighted mix of `tools/call`, `resources/read` and `prompts/get` steps over the same connections and bounds:

```bash
mcp-inspector --cli <server> --method tools/call \
  --load --load-scenario scenario.json --load-duration 30 --load-concurrency 20
```

The scenario replaces `--tool-name`, `--tool-arg`, `--tool-args-json` and `--tool-metadata`, and the MCP Inspector CLI refuses to combine it with any of them. Keep `--method tools/call` even when the mix includes resources and prompts, because that flag selects the load mode and is still required.